An advisor preparing for an afternoon review meeting hopes to save a step. He would like to pull a longtime client's Vanguard account balance and holdings into Claude, right beside the model portfolios he is considering.

Vanguard Advisor Tools will not do that for him. The connector, listed in the Claude marketplace, has a stated data scope: it is read-only, and it exposes only publicly available US model data. It does not access, return or store any client, account or personally identifiable information (PII).

In practice, the client's balance and holdings have to come from somewhere else. What the connector can give him is the model side of the comparison. Given a need to solve for a target portfolio, it returns detailed model portfolio data, including expense ratios, asset class, start date and portfolio characteristics.